**Can I stay on `managed-agents-2026-04-01` to keep the old memory list behavior?**

*I send raw HTTP requests and would rather not touch my memory store code.*

Staying on the old header doesn't preserve it. When Anthropic added the `agent-memory-2026-07-22` beta header on July 2, 2026, it also set `managed-agents-2026-04-01` to adopt the same behavior for listing memories on July 22, 2026. That behavior includes a stable, server-defined order, `depth` limited to `0`, `1`, or omitted, and a `path_prefix` that must end with `/`.

On Claude Managed Agents memory store endpoints, the new header replaced the old one, so swap the value:

```
anthropic-beta: agent-memory-2026-07-22
```

Don't send the two together on memory store endpoints, because a request carrying both returns a `400` error.